`query()` in the Python Claude Agent SDK yields a stream of messages that an application can filter into a todo log. Import it from `claude_agent_sdk` along with `ClaudeAgentOptions`, `AssistantMessage` and `ToolUseBlock`, skip everything that is not a tool call in an assistant message, and branch on `block.name`. The `env` entry opts in to the Task tools on models newer than Claude Opus 4.7, Claude Sonnet 4.6 and Claude Haiku 4.5.

```python
import asyncio

from claude_agent_sdk import query, ClaudeAgentOptions, AssistantMessage, ToolUseBlock

async def main():
    try:
        async for message in query(
            prompt="Create a static website and track progress with todos",
            options=ClaudeAgentOptions(max_turns=15, permission_mode="acceptEdits", env={"CLAUDE_CODE_ENABLE_TODO_TOOLS": "1"}),
        ):
            if not isinstance(message, AssistantMessage):
                continue
            for block in message.content:
                if not isinstance(block, ToolUseBlock):
                    continue
                if block.name in ("TaskCreate", "TaskUpdate"):
                    print(block.name, block.input)
    except Exception as error:
        print(f"Session ended with an error: {error}")

asyncio.run(main())
```